The product-legal plugin in Anthropic's anthropics/claude-for-legal repository can work with three kinds of connector: a launch tracker (Jira, Linear or Asana), document storage (Google Drive or SharePoint) and Slack. None of them is required. Its `cold-start-interview` skill states that core features work with file access alone, and that a feature missing its connector falls back to a manual alternative instead of failing silently.